**What a Messages response returns for a generated PDF or Word file**

An app asks Claude for a PDF report and includes an Agent Skill, which is a packaged set of instructions and scripts run by the code execution tool. What comes back from the Claude Messages API identifies the new document by an ID. The same holds for Excel, PowerPoint and Word output. To obtain the document's content, the app has to take that ID to the Files API and download it there. The attribute holding the ID is named `file_id`.